**Q: Our company proxy buffers responses until they're finished, and Claude Code keeps failing with `No response from API`. Which timeout should I raise?**

Raise `API_TIMEOUT_MS`. Claude Code's retry waits one second less than that value for response headers, so a higher setting gives a buffering proxy or gateway time to release the response. The default is 10 minutes, and this example doubles it:

```bash
export API_TIMEOUT_MS=1200000
```

On Amazon Bedrock, raise `CLAUDE_STREAM_FIRST_BYTE_TIMEOUT_MS` as well, because there the retry uses the same deadline as the first attempt. If you see a different pattern, where the first attempt keeps timing out and the retry then succeeds, raise `CLAUDE_STREAM_FIRST_BYTE_TIMEOUT_MS` so the first attempt waits long enough too.